Ctrl+C on a bakery wholesaler's Python order agent ends in a cancellation traceback, and termination signals from the host go unhandled. The agent's tools run in a self-hosted environment of Claude Managed Agents (beta). Running `EnvironmentWorker` as a task and cancelling it on `SIGINT` or `SIGTERM` covers both signals:

```python
import asyncio
import contextlib
import os
import signal
from anthropic import AsyncAnthropic, beta_async_tool
from anthropic.lib.environments import EnvironmentWorker
from anthropic.lib.tools.agent_toolset import beta_bash_tool


@beta_async_tool
async def get_order_status(order_id: str) -> str:
    """Look up a wholesale order by order ID."""
    return f"Order {order_id}: shipped"


async def main() -> None:
    environment_key = os.environ["ANTHROPIC_ENVIRONMENT_KEY"]
    environment_id = os.environ["ANTHROPIC_ENVIRONMENT_ID"]
    async with AsyncAnthropic(auth_token=environment_key) as client:
        worker = EnvironmentWorker(
            client,
            environment_id=environment_id,
            environment_key=environment_key,
            tools=lambda env: [beta_bash_tool(env), get_order_status],
        )
        task = asyncio.create_task(worker.run())
        loop = asyncio.get_running_loop()
        for signum in (signal.SIGINT, signal.SIGTERM):
            loop.add_signal_handler(signum, task.cancel)
        with contextlib.suppress(asyncio.CancelledError):
            await task


asyncio.run(main())
```

The environment key appears twice, as the client's `auth_token` and as the worker's `environment_key`. Custom tools are declared with `@beta_async_tool`, and `contextlib.suppress` absorbs the `CancelledError` raised when the awaited task is cancelled.